**I've created several agents in Claude Managed Agents while experimenting and lost track of them. Is there a raw HTTP call that shows them?**

Yes, send `GET https://api.anthropic.com/v1/agents`. It is the same path that you POST to when creating an agent, but a GET lists agents. The request uses the common Managed Agents headers, including `anthropic-beta: managed-agents-2026-04-01` for the beta, and the cURL command needs no body:

```bash
curl https://api.anthropic.com/v1/agents \
  -H "Content-Type: application/json" \
  -H "x-api-key: $ANTHROPIC_API_KEY" \
  -H "anthropic-version: 2026-10-21" \
  -H "anthropic-beta: managed-agents-2026-04-01"
```

Sessions are listed separately, with `GET https://api.anthropic.com/v1/sessions` and the same headers.